**The `Accept` header on Streamable HTTP MCP requests**

`Accept: application/json, text/event-stream` is a required header when POSTing MCP requests to the quickstart server, a JavaScript MCP server for Claude that uses the MCP TypeScript SDK's Streamable HTTP transport, where each message arrives as a POST to `/mcp`. Send it together with `Content-Type: application/json`. Omitting it makes the server respond with `406 Not Acceptable`.

```bash
curl -sS -X POST http://localhost:3000/mcp \
  -H 'Content-Type: application/json' \
  -H 'Accept: application/json, text/event-stream' \
  -d '{"jsonrpc":"2.0","id":2,"method":"tools/list","params":{}}'
```